Lucía runs a news digest with one coordinating agent and several helpers that each gather material on a topic. She wants the best writing she can get in the final digest, so she is eyeing `claude-opus-4-6`, but she worries that choosing it would make every helper slower and pricier as well.

In Anthropic's Agent SDK for Python, that doesn't have to follow. Her helpers are sub-agents, workers that the main agent starts on demand, and sub-agents can be set to a different model than the main agent. Anthropic's Agent SDK workshop is arranged this way from the start: its default model is `claude-sonnet-4-6`, while its starter sub-agent configs all use `"haiku"`. The workshop describes `claude-haiku-4-5` as the fastest of its listed models and good for sub-agents. Lucía can run the coordinator on `claude-opus-4-6` and the helpers on `"haiku"`.